**Worked example: a number-line item on the slides path**

Suppose a teacher asks for a two-item math check, and the second item asks students to name the fraction marked on a number line. The `k12-check-for-understanding` skill, from Anthropic's `anthropics/k12-teacher-skills` repository, is rendering the check as Claude slides. Its instructions shape the work as follows.

*The figure.* The position of the mark matters, so this figure has to be exact. The skill has Claude draw such figures with a short Python script, in matplotlib or plain SVG. Alt text comes next, under the same rule as a figure's `<desc>`: "enough to work the item, never the item's work done." Here the alt text could describe the endpoints, the equal intervals and where the mark sits, but it would not name the fraction.

*The guide.* The teacher guide is made as a Claude Doc, following Claude Docs' own instructions, and it takes its sections from the teacher template. Both items appear word for word as on their slides, each with its answer and interpretation table and what to look for. Had Claude Docs functionality been missing, the guide would have been written as the teacher `.html` file.

*The fallback.* If the deck itself could not be created or written, Claude's instruction would be to produce both `.html` files as `references/output.md` says, leaving slides unmentioned.

*The handover.* Claude gives the teacher the links in plain words and says nothing about tools or formats.

*The revision.* The teacher later asks to reword one choice in the second item. The skill limits the edit to that item's slide and its place in the guide, so the first item stays as it was in both.